An analyst at a large department exports October usage per person. He gets exactly 1,000 rows for a much bigger staff, and rerunning the request returns the same 1,000.

The Claude for Government Analytics API (beta) returns results in pages, and a request without `page` gets the first page again. His query was:

```text
?group_by[]=actor&limit=1000&starting_at=2026-10-01T00:00:00Z&ending_at=2026-11-01T00:00:00Z
```

While the response's `has_more` is `true`, he sends the same request again, adding `&page=` and the value of `next_page`. The other parameters must stay as they were. Only `limit`, which ranges from 1 to 1000, can change. He repeats this until `has_more` is `false`.

If a request fails with a 400 `cursor_param_mismatch` error, he starts again from the first page, without `page`.